Reading what was said in a particular chat takes more than the chat listing in Anthropic's Compliance API, because the listing object, `ChatListResponse`, carries metadata without messages. The message history, along with file metadata for that chat, comes from a request that names the chat by its `claude_chat_id`. That request goes to the Get chat messages endpoint:

```http
GET /v1/compliance/apps/chats/{claude_chat_id}/messages
```